Elena teaches an evening programming class and wants her students to have an AI helper in their terminals by the end of the first session. She worries that setup will eat the whole hour, so she has started drafting a long handout.

The handout for Claude Code can be short, because setup has only two steps:

1. Install Claude Code by following Step 1 of the Claude Code quickstart.
2. Start it and log in by running this in the terminal:

```
claude
```

On the first run, the command prompts each student to log in to their Anthropic account. Once that is done, Claude is available directly in the terminal for coding work. Claude Code works on macOS, Windows (natively or inside WSL) and Linux, and a more detailed setup guide is at docs.anthropic.com for anyone who gets stuck.